**Comparison: four memory-related entries in the Anthropic Java SDK**

Four additions to the Anthropic Java SDK in 2026 relate to memory. They shipped in different releases, and mixing them up leads to the wrong version being pinned.

| Addition | Version | Date |
|---|---|---|
| Client support for memory tools | 2.16.0 | 2026-03-06 |
| Claude Managed Agents Memory (public beta) | 2.27.0 | 2026-04-23 |
| `agent-memory-2026-07-22` beta header | 2.48.0 | 2026-07-02 |
| Dreaming | 2.49.0 | 2026-07-16 |

*Memory tools* came first, as a client feature. They predate Claude Managed Agents in the SDK, which arrived in April 2026. Ten days after memory tools, version 2.17.0 (2026-03-16) reflected the general availability of the thinking display setting, an unrelated change.

*Managed Agents Memory* is the entry tied to Claude Managed Agents, and it entered the SDK as a public beta.

*The `agent-memory-2026-07-22` header* needs care with dates. Its name ends in 2026-07-22, but the SDK release that added it was published on 2026-07-02. A project does not need a release from late July to have it; 2.48.0 is enough.

*Dreaming* was added in 2.49.0, which also added MCP Tunnels and a session delta accumulator helper for `agent.message` previews. Dreaming works with memory stores: version 2.54.0 (2026-08-13) added `output_behavior` to dream creation, which chooses between creating a new memory store and updating the input store in place.

A project on 2.20.0 has only memory tools from this list. One on 2.30.0 also has the Managed Agents Memory public beta, and one on 2.49.0 has all four.